A teacher who supplies observations about a student to an AI drafting tool might include the student's name by accident. According to Adeel Khan, who founded the K-12 platform MagicSchool, one of his company's tools handles that case by having the AI remove the name in the background. That tool turns teacher observations into comprehensive plans while protecting student privacy, and Anthropic's case study identifies it as MagicSchool's Individual Education Plan (IEP) generator.